A mattress retailer wants his ad to end on a woman lying down, completely at rest, and he plans to feed the video model a photo of exactly that for the last clip. The QuickDesign skill's cardinal rule for the closer, the final segment of a multi-segment video, warns against it: "Don't use a 'still life' reference image for the closer." A still-life reference shows the subject already in the final pose, such as lying down, fully relaxed, hands at sides, mouth closed.

According to the skill, Seedance, the video model (QuickDesign lists Seedance 2.0), then has nowhere to go and "produces 11s of frozen output that looks dead." The retailer needs a reference that catches the subject mid-gesture, generated with nano-banana-2 if needed, along with action lines built on concrete movement.